Kenji, a staff scientist in an ecology group, uses more than one AI tool and has started to worry that he accepts suggestions without weighing them. He wants better output, and he wants to remain the one making the calls. In AI Fluency for Scientists (beta), a Claude Academy course, the part titled "Build good habits for working with AI" starts from the point that how you work with an AI affects the result as much as what you ask for. It teaches seven habits. They apply to any task and any AI tool, so Kenji can carry them beyond Claude, and they are meant to improve results while the thinking and the decisions stay his.